# Questions and answers: MCP tokens and secrets in Claude Code

These answers cover Model Context Protocol (MCP) servers that Claude Code reaches over HTTP or SSE with an OAuth login.

**A server rejected my token, yet I was never asked to log in. Why?**
After a `401 Unauthorized` response to a stored token, Claude Code tries again on its own. If your stored login has a refresh token, which is a credential for getting a new token, Claude Code refreshes the token and retries the request.

**Why do a server's tools work when I appear to be signed out?**
That happens when the stored login had no refresh token. Claude Code then makes one connection without the token. If the server answers, its tools are usable in the signed-out state, and the rejected token is deleted.

**What if the extra attempt fails?**
In both cases, a second rejection causes `/mcp` to show that the server needs authentication.

**I added a server with `--client-secret`. Is the secret in my config?**
No. The client secret is stored securely outside the config, in the system keychain on macOS or in a credentials file.

**How do I sign out of a claude.ai connector that I use in Claude Code?**
Go to claude.ai/customize/connectors and disconnect it there.